A developer has three checks for a Claude-powered ferry timetable assistant and wants the report to lead with whether the departure time was correct. Bold text and a renamed column haven't changed which number comes out on top.

For evals in the `/claude-api build-eval` layout, position decides the headline metric, which is the score the report leads with. The report reads the `metrics` list in `.claude/hillclimb/<flow>/_state.json` and takes the first entry with `kind: "binary"`. If no entry is binary, it takes the first entry in the list.

The departure-time check therefore goes first, ahead of something like a format check that passes on every case. Because of the binary rule, a non-binary metric listed first still loses the headline to any `kind: "binary"` entry further down the list.